**Our delete call for a Claude Tag Bundle credential returns 403, and the body says `claude_tag_credentials_not_enabled`. I figured my API key was wrong, but is it? We still need this credential gone.**

That code is about your organization: Bundle Credentials are not enabled for it. The Claude API's beta Delete Bundle Credential endpoint (`DELETE /v1/organizations/claude_tag/bundles/{bundle_id}/credentials/{credential_id}`) returns HTTP 403 in this situation, with `claude_tag_credentials_not_enabled` as the value of `error.details.error_code`. It is a different code from `api_key_scope_missing` and `organization_level_scoped_api_key_required`, which also use status 403. There is still a route to removing the credential: an organization owner can delete it in claude.ai, so pass the request to one of your owners.